Every month, Yusuf hand-copies rules from his company's Claude Code policy file into the device-management profile, because otherwise only one of the two seems to count. He administers Windows workstations for an engineering consultancy.

Claude Code has a setting that ends the copying:

```json
{ "managedSourcesBehavior": "merge" }
```

With `"merge"`, Claude Code applies every admin source that delivers a policy key and combines them by kind of key. Admin sources are remote settings, MDM or OS-level policies such as the HKLM registry key, and managed settings files. A policy key is any settings key other than `wslInheritsWindowsSettings` and `managedSourcesBehavior`.

Two limits matter to Yusuf. The `"merge"` value requires Claude Code v2.1.242 or later. The HKCU registry, which users can write to, is not an admin source and stays out of the combination.